# Code review: calling the self-improving SQL function (Python)

This change builds on the Claude Cookbook guide "Text to SQL with Claude" (September 23, 2024). The guide's function `generate_prompt_with_self_improvement(query, max_attempts=3)` asks Claude for SQL through the Anthropic Python SDK, executes it, and on failure sends the error text back for a corrected query.

Submitted code:

```python
final_sql, result = generate_prompt_with_self_improvement(user_query)
print(final_sql)
display(result)
```

**Approved: using the loop.** The guide describes executing the SQL and feeding errors back as making the system far more reliable for real-world applications. Adjust `max_attempts` to the use case and performance requirements.

**Blocking: the failure path is unhandled.** When the attempts run out without a valid query, the function returns `None, None`, and this code would print those values as if they were an answer. Guard the output:

```python
final_sql, result = generate_prompt_with_self_improvement(user_query)
if final_sql:
    print(final_sql)
    display(result)
else:
    print("Failed to generate a valid SQL query.")
```

**Follow-up: give the first attempt more to work with.** The loop retries only when execution raises an exception, so richer prompts are a separate improvement. The guide suggests including a few rows of real data for each relevant table, for instance inside `<data_sample>` tags with a header such as `id | name | age | department_id | salary | hire_date` followed by pipe-separated rows.

**Follow-up: describe the columns.** Useful statistics are the share of empty values, the range of each number column from lowest to highest, and the most common values of each category column. Known issues or special cases in a column or table belong in the prompt as data quality notes.